Clicking **Open session** lets an administrator read an entire Claude Managed Agents session during a risk detection investigation. The control is reached through the evidence of a finding. Expand the finding for the flagged agent, go to **From the transcript**, which shows the evidence, and open one of the excerpts. Then click **Open session** to see the whole session.